**Q: Marketing wants a new brand name checked, and separately I may need to write to someone who is using our mark. Which Claude for Legal agents fit?**

Look at the `ip-legal` plugin in Anthropic's Claude for Legal. For the new name, the Trademark Clearance Screener does first-pass clearance with a knockout check and confusion heuristics. For the letter, the Cease & Desist Drafter drafts or triages a C&D (cease-and-desist letter), calibrated to your enforcement posture.

```
/ip-legal:clearance
/ip-legal:cease-desist
```

The screener is a first pass only. Claude for Legal outputs are drafts for attorney review, and the plugins are built with explicit gates before anything is filed, sent or relied on.